**Q: I'm curious what people were actually building with Apple's Foundation Models framework before Claude could be called from it. Any examples?**

Anthropic's June 8, 2026 announcement listed three kinds of on-device features that Apple's Foundation Models framework already powered at that point. Journaling apps surfaced personalized prompts, document apps summarized contracts, and learning apps explained a concept at a student's level. Anthropic said that adding Claude extends each of those patterns. The addition came through a new Swift package that lets an app use Apple's framework, which gives native access to models from Swift, to call Claude for more complex workflows.